Deleting an Admin API key through its endpoint was supported in Anthropic's `ant` command-line tool only briefly, because 2.23.0 (2026-12-21) took that endpoint out one week after it appeared. It had arrived on 2026-12-14 together with reading, updating and listing Admin API keys, narrowing the API key list by type or principal, and a new field called `key_type`. All of those additions shipped in `ant` 2.20.0.